**Decision guide: should a lab head invest time in agentic tools?**

This guide follows the advice that Professor Daniel MacArthur of the Garvan Institute of Medical Research gave in Anthropic's customer Q&A, when asked what he would tell research organizations thinking about adopting AI.

**If you feel too busy to try the tools yourself.** MacArthur had heard this from a lot of research leaders, who were nonetheless excited about their postdocs using the tools. He replied that leaders can benefit the most. They already have deep experience in carefully designing research questions and interpreting complex results, and agent-based approaches need exactly that. He found it hard to imagine a higher-leverage activity for a lab head than a few afternoons spent getting up to speed with a system like Claude Code.

**If you are unsure what you would use it for.** His own list offers a starting point. With Claude Code he had built new data visualization portals, made sense of complex data sets, learned new topics and pulled information together for better decisions. He said it had "completely transformed" his work as both a scientist and a leader.

**If your organization has signed an enterprise agreement and considers the job done.** MacArthur said the agreement is not enough. His test is speed: how fast a postdoc who is excited about agentic coding tools reaches the point of writing real software with them. Passing it means supporting teams, building the right guardrails and clearing obstacles out of their way.

**If you expect the change to be simple.** He cautioned that it isn't easy and may require substantial changes to things like IT governance. He nevertheless expected a massive difference, over the next couple of years, in the output of organizations that successfully empower their teams.